Marcus leads quality assurance for a company that makes scheduling software. Too many defects reach customers first and his team second, and he suspects reviewers approve changes without seeing enough of the surrounding picture. He would like problems found while a change is still a proposal.

GitLab, a DevSecOps platform listed as "Powered by Claude" on the Claude Marketplace, makes a claim about that stage. Under the heading "Review changes with more context," its listing says that AI support on merge requests and code review helps teams catch issues earlier, before release. A merge request is a proposed change awaiting review, so the support is applied at the point Marcus cares about. The listing's wording is that the AI support helps teams catch issues, which describes assistance for the people doing the review.